Diego is a student building a study-group app for a course project. He has installed the Zoom meeting package and now cannot tell where in his React Native code it should be started.

The Meeting SDK React Native setup guide in the partner-built Zoom plugin (GitHub repository anthropics/knowledge-work-plugins) initializes the SDK with a provider component. Diego imports `ZoomSDKProvider` from `@zoom/meetingsdk-react-native`, passes it a `config` object, and places the whole app inside it:

```tsx
import { ZoomSDKProvider } from '@zoom/meetingsdk-react-native';

<ZoomSDKProvider
  config={{
    jwtToken: '<MEETING_SDK_JWT>',
    domain: 'zoom.us',
    enableLog: true,
    logSize: 5,
  }}
>
  <App />
</ZoomSDKProvider>
```

In this example `<App />` is the child of `ZoomSDKProvider`, so the provider wraps the application. This is the guide's fourth step, which follows installing the package, respecting its support boundaries and aligning SDK versions.